The review-campaign-posts skill belongs to the Hermoso Creators & Affiliates plugin in the Claude marketplace. It reviews what creators submitted to a Hermoso creator campaign, a campaign in which a brand pays creators for posts. The review includes the creators waiting to join and the posts waiting for a decision, with the views, likes and comments that each platform reports.